The team behind a language-tutoring chatbot resends earlier tutor replies with each request. One older service also writes the start of Claude's next reply for it. Having heard that supplied assistant text now causes errors, they wonder whether both patterns must go.

Only one is affected. A prefill is a partial assistant message that Claude continues from, and the Claude API has dropped support for it on the last assistant turn, starting with Claude 4.6 models and Claude Mythos Preview. Assistant messages elsewhere in the conversation still work, so the tutor's past replies can stay. Earlier models also continue to accept prefills, which means the older service keeps working while it runs on a model from before Claude 4.6.

When that service moves to a newer model, the prefill must be removed. Model intelligence and instruction following have advanced enough that most former uses no longer need one.